`createMcpExpressApp()` shouldn't be used in a TypeScript MCP server that supports Claude file transfers, because it adds `express.json()`. By default, that body parser refuses a call over 100 KiB. Express can also log a call that the parser can't read, including its `requestState`, the value that links the two calls of an upload. Run no body parser on `/mcp` unless the server needs one for lazy authentication. File transfers rely on the experimental `io.modelcontextprotocol/files` extension.